**What happens if an MCP result has no `cacheScope`?**

*I figured leaving `cacheScope` out is the cautious choice and keeps the response private. Is it?*

No, omitting it gives the more permissive behavior. In SEP-2549, the Final Model Context Protocol (MCP) proposal created 2026-04-09, `cacheScope` controls who may cache a response, much like HTTP `Cache-Control: public` versus `Cache-Control: private`. It has two values, `"public"` and `"private"`, and an absent field defaults to `"public"`. That default lets shared caches serve the response to any user. To restrict caching to the requesting user's client, set `"private"` explicitly. The SEP preserves the design as accepted, so verify the default against the current MCP specification.